Paid levers are latency changes that raise what a Claude API workload costs, and a measured latency search treats them conditionally. Unless the user has named a cost limit per task or said that speed at any price is fine, paid levers are priced and described but not measured. They carry a note such as "not tried: above your cost limit". The exception is pairings that could stay within the limit, which may be measured.